Enterprise-managed authorization for connectors is a Claude feature that provides central authorization for MCP connectors. Anthropic announced in the Claude changelog that the feature had left beta and become generally available. The entry was titled "Enterprise-managed authorization for connectors is now generally available", and it described admins provisioning MCP connectors through their identity provider.